**Does Anthropic actually use Code Review itself? Any numbers?**

Yes. Anthropic runs Code Review, the multi-agent pull request reviewer in Claude Code, on nearly every pull request (PR) inside the company. In March 2026 it reported a before-and-after figure for its own PRs: before Code Review, 16% received substantive review comments, and with it, 54% did. These are Anthropic's own internal figures, published when it announced the feature.